**Q: I'm new to this API. I assumed there would be one endpoint to create a group's Claude Code settings and a different one to update them later. Where's the second one?**

There isn't a separate one. The beta Claude Code Managed Settings API uses one call for both jobs, and a `POST` to an RBAC Group's path creates that group's Claude Code managed settings or replaces them:

```
POST /v1/organizations/claude_code/managed_settings/rbac_groups/{rbac_group_id}
```

Reading uses the same path with a different method. A `GET` retrieves that one group's managed settings:

```
GET /v1/organizations/claude_code/managed_settings/rbac_groups/{rbac_group_id}
```

In both calls, `{rbac_group_id}` identifies the RBAC Group you are working with.